**Timeline: Jeff Rubin and the Claude rollout at Syracuse University**

The dates below are relative to Anthropic's Claude Enterprise customer Q&A "Why Syracuse University gave Claude to 30,000 students, faculty, and staff," an interview with Jeff Rubin, Syracuse's Senior Vice President and Chief Digital Officer.

- **Thirty years of teaching.** By the time of the interview, Rubin had taught at Syracuse for 30 years.
- **About five years before.** Rubin said he started working with the chancellor on a digital transformation strategy.
- **Two years before.** He was appointed the university's inaugural Chief Digital Officer. The role covers enterprise security, applications, academic computing, research computing, and data and AI, which he called the newest area.
- **Early in the strategy.** Rubin recalled setting the goal this way: "we're not just going to adopt AI. We're going to equip our people to use AI effectively." For him that meant access to Claude for everyone, handled as the university handles Microsoft Office.
- **Across the two years before the interview.** Rubin led the rollout of Claude to every student, every faculty member and every staff member, a population of 30,000.
- **The week of the interview.** Syracuse launched Clementine, a system for searching classes. Rubin said it uses Claude Opus 4.6 to query the university's enterprise data in real time through custom MCPs, the connections by which it reaches that data. Clementine sits on top of millions of rows. A student asks a question in natural language, and the answer is specific to that student's situation.